**Q: The intake sheet Claude drafted from our contracts is decent, but I can't see where values came from and the columns don't match ours. Any fixes?**

Two changes address this in contract to ledger extraction with Claude Cowork. For traceability, add this line to your prompt:

```
cite the section number for each extracted field
```

Each ASC 606 value then carries its clause reference, which keeps the audit trail one click from the value. For format, drop a filled example intake sheet into the working folder next to the contracts. Claude matches that example's column order, naming and dropdown values exactly.